**Q: If my Claude Code dynamic workflow needs to dedupe results or filter them between stages, I have to pay for another agent to do that, right?**

No extra agent is needed. A dynamic workflow is a JavaScript script that spawns subagents, and ordinary JavaScript between the agent calls takes care of filtering, deduplication, merging and loops. That logic is exact, runs instantly and consumes no tokens.

Take a fact-check where verifier agents label each claim "confirmed", "contradicted" or "unverifiable", and only the confirmed claims should go to a skeptic agent for a challenge. Selecting those verdicts is a plain filter in the script, so the routing costs zero tokens. The token spending in a workflow comes from the subagents themselves.